The cold-start interview of the `product-legal` plugin, in Anthropic's anthropics/claude-for-legal repository, saves its result as a practice profile at this config path:

```
~/.claude/plugins/config/claude-for-legal/product-legal/CLAUDE.md
```

Claude is told to create the parent directories if they are missing. The structure of the profile comes from a template at `${CLAUDE_PLUGIN_ROOT}/CLAUDE.md`, which serves as the section scaffold for the completed file.